**Making a cron review job easy to monitor**

Output from a cron job is most useful when its outcome can be searched for in a log and its failures appear in the exit status. The Claude Cookbook's scheduled repository reviewer covers both needs. Searchable `VERDICT` and completion lines report how each review ended, and a failed run is caught by a narrow `except ResultError` clause that makes the process exit non-zero. The file that does this is `scheduled_review.py`, the recipe's Python companion script built on the Claude Agent SDK (`claude-agent-sdk` 0.2.140 or later).